**My Claude in Chrome task needs an account login partway through. Does it have to stop at the login page, or do I need to type my password into the chat?**

There is another route: 1Password for Claude, which is in beta on macOS. When a Claude in Chrome task requires signing in, Claude can request the login from 1Password instead of stopping at the login page. You approve each request with biometrics, so every sign-in passes through you. 1Password then fills the credential directly, which means Claude never sees your password or your one-time code. Claude in Chrome itself, the browser extension that lets Claude act on websites for you, requires a paid plan: Pro, Max, Ultra, Team, or Enterprise.